**Where Research looks for information**

Research in the Claude apps starts when a user who has turned it on asks Claude a question. Claude then kicks off the research process across two kinds of material: the web and the user's internal context. Internal context includes sources such as Gmail, Google Calendar, and Google Docs, when those are connected. Research requires a paid plan (Pro, Max, Team, or Enterprise) and web search turned on, and it works on web, desktop, and mobile.